**Plugin folders left out to protect the prompt cache**

A TypeScript Agent SDK application can ask Claude Code to hold back a plugin reload that would invalidate the conversation's prompt cache. When such a reload is held, new folders requested in the same call do not join the session. If you want them anyway, call `reloadPlugins()` a second time with an identical `addPlugins` list (Agent SDK v0.3.301 and Claude Code v2.1.301 or later) and omit the hold. The hold is requested with `holdOnCacheImpact`, and the response reports it as `held: true`.